A physics teacher's grading helper lets Claude run calculations to check students' answers. She wrote it to handle "it worked" and "it failed", and a third kind of reply now slips past both branches.

For the code execution tool in the beta Claude Messages API, a `code_execution_tool_result` content block has a `tool_use_id` and a `content` field with three possible shapes. It can be a `code_execution_result`, an `encrypted_code_execution_result` (returned in its place when the code called the web search tool) or a `code_execution_tool_result_error`. The error object's `error_code` is one of `invalid_tool_input`, `unavailable`, `too_many_requests` or `execution_time_exceeded`. Three branches cover them, shown in Python on the parsed block:

```python
c = block["content"]
if c["type"] == "code_execution_result":
    print(c["stdout"])
elif c["type"] == "encrypted_code_execution_result":
    print("Exit code:", c["return_code"])
else:
    print("Tool error:", c["error_code"])
```